`compact-2026-01-12` is the beta header that Claude Messages API requests must send to use threshold compaction, which has the API summarize older context once input tokens reach a trigger. The feature is in beta on select models only. On data handling, it is eligible for zero data retention, with restrictions applying to Covered Models, and it is not HIPAA eligible. The Python SDK takes the header through `betas`:

```python
response = client.beta.messages.create(
    betas=["compact-2026-01-12"],
    model="claude-opus-5-6",
    max_tokens=16000,
    messages=messages,
    context_management={"edits": [{"type": "compact_20260112"}]},
)
```